**One-hour tokens and two OAuth types for Zoom GraphQL calls**

An access token that lasts 1 hour, obtained through either Server-to-Server OAuth or user-authorized OAuth, is what authorizes a GraphQL call to Zoom. The token goes in an `Authorization: Bearer <access token>` header next to `Content-Type: application/json`, as in Python:

```python
headers={
    'Authorization': f'Bearer {access_token}',
    'Content-Type': 'application/json'
}
```

This is the OAuth 2.0 setup of the Zoom REST API, and the beta Zoom GraphQL API reuses it, as the Zoom plugin (partner-built, in Anthropic's knowledge-work-plugins repository) documents.